What will a Claude job cost once caching and batching enter the picture? For Claude Opus 4.8 the inputs include $6.25 per million tokens for a 5-minute cache write, $10 for a 1-hour cache write, and 50% off input and output through the Batch API. To run the same calculation for another model, a developer needs the full price list, found at https://platform.claude.com/docs/en/about-claude/pricing on the Claude Platform page named Pricing.